**Suspended organization or exhausted credit?**

Either problem can stop a customer-billed Claude API request in Claude Platform OAuth linked billing (beta). A refusal ahead of any reply means that Anthropic can't bill the organization, with suspension as one example and no explanation in the response. A cut after Claude began replying usually means that credit ran out, although suspension remains possible. With streaming off, both reach you as HTTP `402`, so cover both: have the customer check their Claude account and billing status with Anthropic, and buy credits. The code in each case is `linked_organization_billing_unavailable`.